On his first week at a health plan, an intake clerk wants to gather everything in advance so that an automated authorization review does not stall on missing details.

Step 1 of the Intake & Assessment subskill, part of the prior-auth skill in Anthropic's anthropics/healthcare repository, tells Claude to collect four groups of information. Member information covers the name, member ID, date of birth in MM/DD/YYYY form and state abbreviation. The requested service covers the service type, a brief description, CPT/HCPCS procedure codes and ICD-10 diagnosis codes, with each set of codes given as a comma-separated list. Provider information is the ordering provider's 10-digit NPI. Clinical documentation can be pasted notes, an uploaded file or a summary, and multi-line text is accepted.

The service type is one of six: Procedure, Medication, Imaging, Device, Therapy or Facility.